Renata runs a small agency that writes fundraising appeals for charities. Each client needs several takes on one brief, but a wildlife rescue and a food bank call for very different angles, and she is tired of working them out by hand before prompting a model.

Her need matches the orchestrator-workers pattern, described in a Claude Cookbook recipe published on December 19, 2024. One central LLM, called the orchestrator, analyzes each task and dynamically decides which subtasks are most valuable for that particular case. It delegates those subtasks to specialized worker LLMs and synthesizes their combined results.

For Renata, the brief goes to the orchestrator, which chooses the angles. Every angle becomes a subtask for a worker, and the results come back together.